A solar installer's proposal agent relies on two functions that the company's Rust program runs for it. One awaits a sluggish utility-rates service over the network. The other computes roof shading with synchronous code that occupies its thread for a long while. The developer wants agent messages to keep appearing during both.

In Claude Managed Agents (beta), functions that the client executes are custom tools, and their calls arrive on the session's event stream as `Event::AgentCustomToolUse`. Run inline, they hold up the loop that calls `stream.try_next()`. The rates lookup belongs in `tokio::spawn`. The shading calculation blocks, so it goes to `spawn_blocking`. A slow human approval of a tool call gets the same treatment. When a tool finishes, its output is sent as `UserEvent::user_custom_tool_result(id, output)`, where `UserEvent` aliases `BetaManagedAgentsEventParams`, and the loop has been reading events the whole time.